Some sessions are absent when the Claude Compliance API lists remote, cloud-run sessions without a project filter. A client that calls `GET /v1/compliance/apps/sessions/remote` unfiltered and then picks out a project's sessions by their `claude_project_id` value therefore cannot assume that its result is complete. Client-side matching is a workaround for rejected filters and is not equivalent to sending `project_ids[]`.